The Nimble connector for Claude has four crawl tools, each with a name that begins with `nimble_crawl_`. They are `nimble_crawl_run`, `nimble_crawl_status`, `nimble_crawl_list` and `nimble_crawl_terminate`. Crawling is one of the four capabilities that Nimble's Claude marketplace listing names, alongside search, extraction and mapping. The crawl tools make up four of the connector's 18 tools.